An admin of a Claude Enterprise organization who holds a `spend_limit_id` value and wants to see the configured limit behind it can fetch that single row. The Spend Limits API, which only Claude Enterprise organizations can use, serves it at `GET /v1/organizations/spend_limits/{spend_limit_id}`. Authentication is by Enterprise Admin API key, and the key must carry `read:spend_limits`. With the Python SDK, the ID goes to the beta `retrieve` method:

```python
client = anthropic.Anthropic()

row = client.beta.organization.spend_limits.retrieve("spl_01AbCdEfGhIjKlMnOpQrSt")
print(row.id, row.amount)
```